**What owner and permissions should the connect token file have on a Docker Compose MCP tunnel?** *Replacing a leaked token for Claude Enterprise.*

Mode `0400`, with owner and group `65532`. The file is `data/connect-token`, and you write it from the install's deployment directory:

```bash
(
  sudo -v && printf 'Connect token: ' && read -rs TOKEN; echo
  [ -n "$TOKEN" ] && printf %s "$TOKEN" |
    sudo install -m 0400 -o 65532 -g 65532 /dev/stdin data/connect-token &&
    sudo ls -l data/connect-token
)
```

The script prompts for the new token, pipes it into `install`, and lists the result. In that `ls -l` output, look for the current time and a size above zero, which show that the new token was written. After that, the tunnel client still has to be recreated.